Costs at a contract-review startup jumped after a small optimization. Reviewers hold long conversations with Claude about one agreement, and the code now changes Claude's reasoning settings from message to message, depending on how hard each question looks.

The likely cause is the way thinking and prompt caching interact on the Claude API. Prompt caching bills earlier turns, thinking included, at the cache read rate, which differs by model. Certain changes invalidate that cache when thinking (Claude's reasoning before an answer) is in use. The fix is to keep the thinking settings the same throughout the conversation so that the cache keeps matching.

A second change deserves the same care. Thinking block clearing removes thinking blocks from earlier turns, and after it the cache misses from the first cleared block. Claude also loses the reasoning that those blocks held.